**Deciding whether a stopped turn can continue**

A sports-almanac site has Claude write long season reviews. Its Python worker reads the continuation token whenever a reply looks cut off, and it occasionally crashes because no token is there.

In Resumable Messages, a Claude Platform beta that uses the header `resumption-2026-10-08`, the deciding value is `stop_details.resumption`. When the turn can be resumed, it has this shape:

```json
{"type": "available", "token": "..."}
```

Its other types are `unavailable` and, at a refusal, `available_on_other_model`. More types can be added, so the worker should test for `available` itself. Ruling out the known alternatives isn't enough. With the response parsed from JSON into a Python dictionary:

```python
resumption = response["stop_details"].get("resumption") or {}
if resumption.get("type") == "available":
    token = resumption["token"]
```

In every other case the worker reads `stop_reason` to decide what to do next.